# True or false: five statements about Claude Platform on AWS

**1. The Excel Skill must be installed before first use.**
False. All pre-built Agent Skills (PowerPoint, Excel, Word, PDF) work without extra setup. They and custom Skills are specified in `container.skills`, the parameter used on the Claude API.

**2. Prompt caching offers only a 5-minute lifetime.**
False. The 5-minute TTL, the 1-hour TTL and automatic caching are all available for tools, system prompts and message history. SSE streaming, batch processing and the Files API are supported as well.

**3. Connecting through AWS PrivateLink leaves the base URL unchanged.**
True. Create an interface VPC endpoint in the workspace's AWS region with the service name `com.amazonaws.{region}.aws-external-anthropic`. With private DNS enabled on that endpoint, `aws-external-anthropic.{region}.api.aws` resolves to it inside the VPC, so SDK clients and cURL keep their URL.

**4. A Google Cloud KMS key can serve as a customer-managed encryption key (CMEK).**
False. Neither Google Cloud KMS nor Azure Key Vault keys can be registered. CMEK takes a single-region AWS KMS key that lives in the same AWS account and region as its workspace.

**5. The Admin role alone is enough to turn on the Compliance API.**
False. Turning it on in the Claude Console requires the Admin role together with the `UpdateComplianceSettings` IAM action. Once it is on, AWS credentials can read its Activity Feed and call the Safety Cases API, which is in beta.